Incognito chats are left out when Claude searches previous conversations. An incognito chat is a temporary conversation that isn't saved to chat history or to Claude's memory, and Claude won't pull information from one while looking through past chats. If a user works out a travel itinerary in an incognito chat and later asks Claude in a regular chat to search earlier conversations for it, the incognito chat won't supply that information.